So that Claude hits block rules less often, Claude Code 2.1.353 began showing it the rules that a user has written under `permissions.deny`, `autoMode.soft_deny` and `autoMode.hard_deny`. This holds on every provider. When a command is blocked anyway, the user sees a prompt only if a reason was given for the block, and that prompt carries Claude's description of the command. Both changes concern auto mode.